Tool definitions, system instructions, an uploaded document, a screenshot and a conversation with tool calls can all appear in one Claude API request, and prompt caching can end a prefix at any of them. System text blocks and tool definitions are eligible, along with message blocks of the types `document`, `image`, `text`, `tool_use` and `tool_result`. The limit is on quantity: a developer has to pick no more than 4 spots per request. Each chosen block receives the `cache_control` field.